**Q: I'm new to Enterprise Frontier Safeguards and we use Google Cloud Storage. What goes in the bucket, can we look at it, and what does setup involve?**

Customer-owned storage for Enterprise Frontier Safeguards (EFS), which is in beta, keeps a workspace's Sealed Safety Data in a Cloud Storage bucket in your own cloud account. Although the bucket is yours, your team can't read Sealed Safety Data. Setup has three parts, in this order:

1. Check your Google Cloud organization policies.
2. Create the bucket and test it.
3. Use the bucket in a workspace.

Read up on the third part before you begin the first.